`description` is an optional string on a custom tool (`BetaTool`) in the Claude beta Messages API that explains what the tool does. It should be as detailed as possible, because more information about what the tool is and how to use it leads to better performance from the model handling the request. Natural language in the description can also reinforce important aspects of the tool's input JSON schema.

```json
{
  "name": "get_weather",
  "description": "Returns the current weather for one city. Pass the city name in the required city field.",
  "input_schema": {
    "type": "object",
    "properties": {"city": {"type": "string"}},
    "required": ["city"]
  }
}
```